**Lead, reviewers, test writer on Claude Managed Agents. Who edits the code, and who decides which review findings are real?**

The lead does both. In the engineering pattern with specialists (multiagent sessions, beta), the lead makes the code change itself. It then sends one identical brief to several threads of a read-only reviewer agent, which gives it independent passes, and hands the test writer a self-contained brief. When the reports return, the lead removes duplicate findings and checks each remaining one against the code. The fix and the summary stay with the lead. The specialists' configs support this division: the reviewer has only `read`, `glob` and `grep`, and the test writer's `system` prompt tells it not to edit non-test code and to report code that looks wrong instead.